**Q: Our users often pause a few minutes between messages. How do I make a self-hosted worker stay with the session longer?**

Raise `--max-idle`. For the `ant` CLI worker in Claude Managed Agents (beta), it sets how long the worker waits on an idle session. Once the time passes, `ant beta:worker run` exits and `ant beta:worker poll` moves on to the next work item. The default is `60s`, and `0` turns the timeout off. Idle time with a `requires_action` stop reason does not count toward the limit.

Placement matters. A poller running sessions in process takes the flag directly. A poller with an `--on-work` script ignores it, so put it on the `run` command that your script starts:

```bash
ant beta:worker run --max-idle 300s
```